An engineering manager, Hannah, wants numbers before her team adds note-keeping between runs to their literature-review agent. How much rereading does it actually avoid?

The Claude Cookbook context engineering tutorial (March 20, 2026) measured this for the Claude API's memory tool (`memory_20250818`), which lets an agent save notes to a persistent `/memories` directory. A follow-up session had to compare eight model organisms for aging research, four of which an earlier session had already covered.

With the earlier session's notes, the follow-up needed 4 file reads and 3 memory operations, and its context peaked at 172,623 tokens. With an empty `/memories`, the same task needed 8 file reads and 2 memory operations, and context peaked at 333,977 tokens.

Memory saved four file reads at the price of one more memory operation. The result depended on comprehensive first-session notes. With sparse or poorly organized notes, the follow-up would fall back to rereading.